**Sending headers with Claude Desktop bootstrap requests**

Headers for the requests that Claude Desktop makes for bootstrap remote configuration became configurable with v1.32885.1, dated 2026-08-18. They can be given as an object or through a helper script set as a string. JSON configuration puts the object in `headers` and the script in `headersHelper`, both inside `bootstrap`:

```json
{"bootstrap": {"headers": "<object>", "headersHelper": "<string>"}}
```

For plist or registry deployment through MDM, the object is named `bootstrapHeaders` and the helper script key is `bootstrapHeadersHelper`.